**Worked example: three pending proposals**

Suppose an in-house attorney uses the Commercial Counsel plugin (`commercial-legal`) from Anthropic's anthropics/claude-for-legal repository and asks, "what playbook updates are pending". That phrase is one of the triggers named for the `review-proposals` skill, alongside "review playbook proposals". The skill is also meant for use when the playbook-monitor agent has surfaced proposals or when a user wants to step through deviation-driven playbook changes. In this example the agent has left three proposals, and the session follows the skill's instructions to Claude.

**First proposal: Accept.** Claude is to show the exact diff to the practice profile, the plugin's `CLAUDE.md` file, before writing anything. The attorney reads the diff and explicitly confirms, and only then is the change applied.

**Second proposal: Edit.** The same gate holds. The attorney sees the exact diff first, and the profile stays as it is until explicit confirmation arrives.

**Third proposal: Defer.** Here the instruction is to log the decision and not modify `CLAUDE.md`. Had the attorney picked Reject, the handling would have been the same: a logged decision and no change to the profile.

**Closing the session.** All three proposals are now resolved. The skill tells Claude to show a summary of what changed and, after that, to archive the proposals file.